A reader who doubts a score from an eval hillclimb on a Claude app should be able to click through to its source. For that reason table cells point to their trace files when those exist, and every round shows its diff plus the opening line of its change note, `change.md`. The principle for custom hillclimb results pages, those made beyond `report.html`, is that each number leads to its evidence by link.